**Q: When I fetch a Confluence page as `atlas_doc_format`, the value is a nested JSON object I can drill into and send back as an object, correct?**

Not quite, in either direction. In the Confluence Cloud REST API, the `atlas_doc_format` body value is a JSON string that contains an ADF document, so it has to be parsed a second time after the response itself is parsed. The `confluence-api` skill reference in Anthropic's `claude-tag-plugins` repository gives this `jq` command for it:

```
jq '.body.atlas_doc_format.value | fromjson'
```

Writing follows the same rule. The value must be a JSON-encoded string, not a nested object, so encode the ADF document into a string before placing it in the request body.